**Q: Is the practice draft in the ramp onboarding supposed to be something I critique instead of a model answer to copy?**

Yes. In the second practice exercise of the ramp skill, part of Anthropic's legal-clinic plugin (anthropics/claude-for-legal), the student uses the intake from the fake client interviewed earlier and runs:

```
/draft eviction-answer
```

A first draft comes back. The student reads it and says what is right about it, what is wrong, and what they would change before showing it to the professor. The skill states the point of the exercise directly: "the draft is competent but not final." The student is meant to learn to read the output critically and not simply accept it.